**`user.define_outcome` returns 400 on my self-hosted server**

*I send `user.define_outcome` so a grader scores the work against my rubric. My self-hosted Managed Agents server answers 400. Bad payload?*

Fixing the payload won't help. Outcomes, where a grader checks work against a rubric, aren't available on a self-hosted Claude Managed Agents server, and a `user.define_outcome` event gets a `400` error. Describe the task in a `user.message` event instead. With the Python SDK pointed at your server:

```python
import os

from anthropic import Anthropic

client = Anthropic()
client.beta.sessions.events.send(
    os.environ["SESSION_ID"],
    events=[
        {
            "type": "user.message",
            "content": [
                {"type": "text", "text": "List the files in the working directory."}
            ],
        },
    ],
)
```